**Text from old proposals that can serve again**

Earlier grant applications and bids contain material that later drafts can reuse. Staff bios and boilerplate on the organization's background and history are two such pieces. Program descriptions are kept program by program, and past performance write-ups by contract or grant. Budget narratives, standard cost categories, logic models, theories of change and evaluation plans are saved too, and each letter of support is noted with its provider. Extracting these from past submissions is a step in grant-rfp-writer, a skill in Anthropic's Small Business plugin.